Hannah runs a small game studio, and her programmers use Claude Code. A co-founder asks her a fair question: if the studio lets Anthropic use its coding sessions, what does that sharing actually accomplish?

The arrangement in question is Anthropic's Development Partner Program, in which eligible organizations voluntarily share their Claude Code sessions. Anthropic names three things the shared sessions help it do. They help enhance Claude's coding capabilities across all users, so improvements are not reserved for the organizations that share. They help improve Anthropic's models on the basis of actual developer workflows, such as the daily work of Hannah's programmers. They also help advance the field of AI-assisted coding. Before deciding, Hannah should know that shared data is stored for up to two years, even if the studio later leaves.